**Limits of `prefix_mismatch_behavior` set to `"error"`**

`prefix_mismatch_behavior` in `"error"` mode makes one kind of problem loud on the Claude API: an edit to conversation content that precedes a replayed `thinking` block. It is not an alarm for model changes. As of 2026-09-03, a request that switches models returns 200 in this mode, as observed with `claude-opus-5`, `claude-opus-5-5`, `claude-fable-5` and `claude-fable-5-1`. Model compatibility is handled by a separate test, the model check, which drops unreadable blocks and has no error setting.